**Q: Say I need to change something in GoHighLevel that has nothing to do with bots. Which skill in the AI Agents for GoHighLevel plugin handles that?**

That is the job of `more-gohighlevel-tools`. This skill in MakeBox's AI Agents for GoHighLevel plugin for Claude reads or changes any part of GoHighLevel other than AI agents. It can also show everything MakeBox can do there, which the plugin's listing puts at more than 700 actions for contacts, conversations, calendars, deals, workflows, invoices, emails, social posts and more. It is meant for use when no other installed skill fits the request. A request about an agent's hours, for example, belongs to `set-agent-hours` instead.